Staff at a travel agency use a vendor's Claude-based assistant to plan itineraries, and a developer wants to open the same assistant to travelers once Anthropic approves the agency's application from the vendor's link. The approval won't stretch that far. When a company applies through a vendor for zero data retention or Enterprise Frontier Safeguards (EFS, in beta), approval covers only the company's internal use, and the application asks the applicant to confirm exactly that. The employees' itinerary planning is inside that scope, while use by travelers is outside it. EFS in general carries a similar limit: it is for an organization's internal use only, unless Anthropic approves the company to offer EFS to its customers. Serving travelers with EFS would depend on that approval.